The code that reads the input of a tool call may have been written for Claude Opus 4.1 or Claude Opus 4.5. Before sending those Messages API requests to `claude-opus-5-6`, go back over that code. Checking how you read tool input is the Claude Opus 5.6 migration step that covers it, and only those two starting models have it on their list.